# Decision guide: when to use Claude Managed Agents, and in which shape

**Do you want to run the agent loop yourself?** An agent loop is the cycle in which Claude reasons, calls a tool, reads the result and repeats until the job is done. If you would rather not write and operate that cycle, Claude Managed Agents fits, because it hosts the loop on Anthropic's infrastructure.

**What remains your job?** Claude Managed Agents is a suite of APIs for building and deploying agents at scale. You still define each agent's tools, persona and capabilities, set up sandbox environments with the packages and network controls the work needs, and fire off sessions from your own application. A session is one individual run.

**Do you have several separate tasks, or one task with several parts?** The two cases call for different features.

| Your situation | Feature | How it runs |
|---|---|---|
| Separate tasks, such as two tickets on a Kanban board | Parallel sessions | A second session can start while the first is still running. Two sessions get two containers and work on two tasks. |
| One job that benefits from specialists, such as investigating an alert | Multi-agent coordination | A coordinator agent delegates to specialist agents. Each specialist has its own context window, and they share one file system. |

The difference shows in the output. Parallel sessions carry out separate tasks in separate containers. With multi-agent coordination, the specialists report back to the coordinator, which synthesizes their findings into one result, for example a single incident summary.